# Enabling HIPAA and applying the HIPAA configuration are separate steps

Anthropic's Business Associate Agreement (BAA) reaches a Claude Enterprise organization in stages. First, the Primary Owner activates HIPAA compliance under "Data and privacy" in the organization settings and accepts the BAA. The second stage is "the HIPAA configuration," the configuration that the Primary Owner applies to Claude Code (local mode) and Claude Cowork (local mode). Completing the first stage does not complete the second.

The gap between the stages determines what is covered. In an organization that has enabled HIPAA but has not applied the configuration, members can still open Claude Code and Cowork wherever an Owner has turned them on. Access there does not mean coverage. Cowork is not covered. Claude Code is covered only through zero data retention (ZDR) for Claude Code, in the terminal and in the Code tab of Claude Desktop, and ZDR is offered to qualified accounts only. Without ZDR, Claude Code falls outside the BAA.

Claude Code and Cowork therefore differ in how many routes lead to eligibility. Claude Code in the terminal with a Claude Enterprise sign-in, and Claude Code in the Code tab of Claude Desktop, have two: the HIPAA configuration, or ZDR for a qualified account. Cowork in Claude Desktop has one, the HIPAA configuration. Cowork in the cloud has none and is not covered under the BAA whichever steps the Primary Owner has taken.